`PointsResponse`, `ForecastResponse` and `AlertsResponse` are the structs into which the Go Model Context Protocol (MCP) weather server decodes National Weather Service API responses. They use `json` tags only. `PointsResponse` holds the `forecast` URL. `ForecastResponse` holds `ForecastPeriod` entries covering name, temperature, temperatureUnit, windSpeed, windDirection and detailedForecast. `AlertsResponse` holds `AlertFeature` items, each wrapping `AlertProperties`:

```go
type AlertsResponse struct {
	Features []AlertFeature `json:"features"`
}

type AlertFeature struct {
	Properties AlertProperties `json:"properties"`
}

type AlertProperties struct {
	Event       string `json:"event"`
	AreaDesc    string `json:"areaDesc"`
	Severity    string `json:"severity"`
	Description string `json:"description"`
	Instruction string `json:"instruction"`
}
```